Searching for a phrase that an employee remembers typing to Claude returns no hits in a grocery cooperative's internal search tool. The indexer was fed only the output of `GET https://api.anthropic.com/v1/compliance/apps/chats`, the List chats endpoint of the Compliance API for Claude Enterprise organizations. That response holds chat metadata and none of the conversation itself.

The indexer needs a second step. For every chat `id` in the list, it calls Get chat messages, which supplies the chat content, the attached files and the inline artifacts. An inline artifact is a structured document that Claude generates inside a chat. The call uses a Compliance Access Key with the `read:compliance_user_data` scope:

```bash
curl --fail-with-body -sS \
  "https://api.anthropic.com/v1/compliance/apps/chats/claude_chat_01H5CWunD7RpVJ5bHa8RCkja/messages" \
  -H "x-api-key: $ANTHROPIC_COMPLIANCE_ACCESS_KEY" \
  -H "anthropic-version: 2026-10-21"
```

The path pattern is `/v1/compliance/apps/chats/{chat_id}/messages`, requested once for each chat.